**Q: I'm new to this. My understanding is that RNA velocity compares immature and mature transcripts to guess where a cell is heading. Is that about right?**

Yes. The veloVI reference in the scvi-tools skill, part of the bio-research plugin in Anthropic's knowledge-work-plugins repository, explains that RNA velocity estimates the future state of cells by modeling two kinds of RNA. Unspliced RNA is newly transcribed and still contains introns. Spliced RNA is mature mRNA whose introns have been removed. The ratio of unspliced to spliced RNA indicates whether a gene is being upregulated or downregulated. This is why the veloVI workflow begins by generating separate spliced and unspliced counts, which are then held as two layers of the dataset.